The Helm chart, the spawn script, and the SDK poller are the three setups for running one self-hosted sandbox per session in Claude Managed Agents (beta). With the Helm chart on Kubernetes, Anthropic's dispatcher claims work and starts a pod on your cluster for each session. With a spawn script, the `ant` CLI does the claiming and then calls your script, which can launch a sandbox on any platform. With the SDK poller, code that you write both claims the work and launches the sandbox.